**`umask` and a permanent home for the new archive**

The shell's `umask` affects whether an upgraded Docker Compose stack of self-hosted Claude Managed Agents starts. A value stricter than `022` keeps the new stack from starting, so loosen it before extracting the archive:

```bash
umask 022
```

The archive's location matters as well. The new stack runs from the directory where you put it, which therefore has to be permanent.